Picking a mode in Claude Code's `/sandbox` panel affects the project you are in, because the choice is saved in `.claude/settings.local.json`. To have Bash commands sandboxed in all your projects, add `{"sandbox": {"enabled": true}}` to your user settings at `~/.claude/settings.json`. Both routes write the same key, `sandbox.enabled`, a Boolean that starts out `false`. It is valid in user, project, local, and managed files, with limits on the project and local ones.